Graham, a product manager, keeps a spreadsheet of which commits of his team's plugin were checked for listing and how each one fared. He fills it in by asking engineers, and nobody can tell him why the latest release hasn't reached users.

The developer portal for Anthropic's directory already holds that record. At claude.ai/directory/manage, he opens the plugin from **Submissions**. The **Versions** tab on the plugin's page lists each commit the directory has scanned, with the result of its checks.

His second question is answered on the same page: when the newest version isn't live, the plugin's page says why. For what each status in the portal means and who acts next, Anthropic's guide "Track your directory submission" has the explanation.